**The `admin` section of `gateway.yaml` (Claude apps gateway)**

`admin` is an optional top-level section in `gateway.yaml`, the file that configures a Claude apps gateway. Adding it does two things. It enables the `/v1/organizations/spend_limits` endpoint, which mirrors Anthropic's public Admin API, and it turns on per-developer spend enforcement for requests to `/v1/messages`. The keys inside the block set who may use the admin endpoints and tune the spend-limit feature.

```yaml
admin:
  admin_groups: [platform-finops]
```